**Ending a watch or checking its limits**

While Claude Code watches a pull request, working on failing checks, conflicts, and comments, you may want to know what Claude is allowed to do and what restricts it. Ask while the watch is running to get the terms for your code host, using `/ship terms` or `/steward terms`. When you want Claude to quit watching, go to the session that runs the watch and type `/ship stop` or `/steward stop`. A turn already in progress still finishes unless you press `Esc`.